**Staring at "Gateway SSO IdP (OIDC)" in Claude Desktop's third-party inference settings. We use Entra. What do I type in each box?**

Only two of the four fields need a value for Microsoft Entra ID:

- **Client ID**: the Application (client) ID from your Entra app registration
- **Issuer URL**: `https://login.microsoftonline.com/YOUR_TENANT_ID/v2.0`, with your Directory (tenant) ID filled in (GCC High and DoD tenants use `login.microsoftonline.us`)
- **Scopes**: leave empty to get the default
- **Redirect port**: leave empty, since Claude Desktop picks a free port at sign-in

You'll find these under **Developer > Configure Third-Party Inference…**, where **Inference provider** should be **Gateway** and **Credential kind** should be **Interactive sign-in**. When you click **Test connection**, the app can open your browser for the sign-in.